# Retention, routes and scope of Claude OpenTelemetry spans

OpenTelemetry spans about Claude activity can reach an observability platform by two routes. A span that a Claude SDK produces leaves the developer's own environment and goes straight to the developer's exporter. A span that the Claude API emits is sent by Anthropic to a *destination*, an organization-level setting that names an OTLP endpoint and how to authenticate with it.

The export feature is eligible for zero data retention (ZDR), with restrictions that apply to Covered Models. A span's ZDR eligibility matches that of the feature that produced it. HIPAA organizations can export metadata. After delivery, the chosen service holds the data, outside Anthropic, and that service's retention and access controls apply.

Two fields in the Claude Console's destination form shape what the service receives. **Workspaces** selects the workspaces whose spans are sent, and it offers three options: **All**, **Selected**, and **All except**. **Span content**, located in the **Traces** section, is either **Metadata only** or **Full content**.

Choosing **Full content** makes a further optional field available under **Advanced** in the same section: **Maximum content size in MB**. It is the most content that the API sends in each span. The Console prefills it according to the selected **Provider**, and an admin can adjust the number to what the observability platform accepts. An empty field means that the API sends as much as it allows.